An `InvalidArgument` error appears in Office JS when code merges a range with `.merge()` and afterwards assigns `.values` to it. The cause is that the merged range continues to report its original dimensions. Reversing the order avoids the error: put the text in the top-left cell by itself, then merge and format the whole range.

```js
ws.getRange("A7").values = [["SOURCES & USES"]]
ws.getRange("A7:F7").merge();
```

This warning and its workaround are given to Claude in the lbo-model skill, which completes Leveraged Buyout (LBO) templates in Excel and is published in Anthropic's anthropics/financial-services repository.